Improving a customer support AI Agent can mean working on what it knows, how it is set up, or its AI Actions and Procedures. A user can work on all four (knowledge, settings, AI Actions and Procedures) from inside Claude with a plugin from the Claude marketplace. According to its listing, that plugin is Quickchat AI, which also creates the agent from the user's website.